`list_cost` is the cost field inside the `session.usage` event of Claude Managed Agents, the event that summarizes a session's cumulative consumption. It is an object with two members rather than a bare number:

```
{amount, currency}
```

`amount` gives the size of the session's tracked list cost, and `currency` names the currency it is expressed in. The platform rounds the value to the nearest cent, so code that reads `list_cost` receives no sub-cent precision.